**Q: The curl call for listing plugin marketplaces reads `$ANTHROPIC_API_KEY`, so any Anthropic key I have should work, right?**

No, the variable name hides a restriction. List Plugin Marketplaces (`GET /v1/organizations/plugin_marketplaces` in the Claude API) accepts these credentials:

- an Admin API key with the `read:plugins` scope or the `read:org_audit` scope
- a Compliance Access Key with the `read:compliance_org_data` scope, which is accepted only while the Compliance API is enabled

Whichever one you hold, send it as a bearer token:

```bash
-H "Authorization: Bearer $ANTHROPIC_API_KEY"
```

The organization matters too. This endpoint belongs to the Plugins API, which is open to Claude Enterprise organizations only. It is unavailable to Claude Platform (Claude Console) organizations and to organizations with HIPAA readiness enabled.